**Approved normalizations in Claude for Manufacturing**

Approved normalizations are a list of data-fix rules in the Claude for Manufacturing plant profile. Onboarding does not ask for them. Instead, the `data-consolidate` skill writes one row per rule each time the user says yes to a fix. All later runs, whether attended or overnight, apply the listed rules and no others. An example row:

```markdown
| Rule | Source spelling | Matches | Approved by | Date |
|---|---|---|---|---|
| format drift | `4471B` | `PN-4471-B` | J. Okafor | 2026-10-13 |
```